**Sounding like the organization: funder correspondence in the grant-rfp-writer skill**

Anthropic's Small Business plugin includes a skill called grant-rfp-writer, which guides Claude through preparing grant applications and RFP responses. Much of its drafting reference concerns the formal submission, but it also covers the writing that surrounds it: the cover letter, the questions submitted to the funder, and messages exchanged with a program officer, the funder's staff contact.

For all three kinds of writing, the reference tells Claude to read the shared voice profile first. The stated aim is that the text should sound like the organization itself rather than a proposal shop.

The reason given is about relationships. In the skill's words, "A program officer relationship is a real asset for a nonprofit, and correspondence that reads as boilerplate wastes it." A note to a program officer is therefore treated as part of something the nonprofit holds and can squander, and generic language is the way the skill says it gets squandered.

The owner stays in charge at the end of the process as well. Once the pre-submission check has been run, the skill requires the owner to approve the submission explicitly. Before approving, the owner sees what is going out, who will receive it, and by when. The owner also sees what the submission commits the organization to, which the skill names as three things: the certifications, the delivery obligation, and the reporting that follows a win.